**If I run Claude Code's diff mod somewhere the telemetry plugin isn't present, I'd expect the pane to keep working and just not record analytics. Have I got that right?**

Yes, that is how it behaves. The `diff` mod calls `$.telemetry.log` and `$.telemetry.mark` on `$`, the engine object that its hooks receive. The `$.telemetry` noun, meaning that named group of calls on `$`, belongs to the `telemetry` plugin, another mod built into Claude Code that records events as first-party analytics rows. Where `$.telemetry` is absent, the rows that the `diff` mod would have recorded are dropped and nothing else changes, so `/diff` still opens, refreshes and closes its pane as usual.